# Timeline of one pull request under the Claude Security action

This sequence follows a pull request through the sample GitHub Actions workflow of the Claude Security plugin for Claude Code, in which `suggest_patches` is set to `later`.

**The scan runs.** The first job, `claude-security`, examines the pull request's changes. This takes minutes to tens of minutes, according to the size of the pull request. The action's other mode, a scheduled scan of the whole repository, runs for minutes to hours depending on repository size and model.

**The first review appears.** The scan posts one review, always a comment and never an approval or a request for changes. The line beneath its heading says whether the check passes, and why. A small artifact is uploaded as the scan's receipt, and the workflow's closing `Receipt` step must stay so that "Re-run all jobs" does not post the comments a second time.

**The job passes or fails.** The `fail_on` input decides which findings count. Its default, `high`, fails the job on any CRITICAL or HIGH finding. `confident-high` narrows that to CRITICAL or HIGH findings of high confidence, `medium` extends it to MEDIUM, `any` covers every finding, and under `never` no finding fails the job. The merge is blocked only if `claude-security` is a required status check.

**The fixes follow.** After the first job ends, `claude-security-fixes` repeats the same steps with the first job's `report` output. On a small pull request, its review arrives about 9 to 13 minutes after the first one, with a receipt of its own. Setting `suggest_patches` to `"false"` omits fixes.

**The author reviews the fixes.** AI agents write each suggested fix, so each one should be read before it is committed.